`claude auth status --text` shows a developer the end date of their Claude Code sign-in to an Enterprise Admin Console organization:

```
claude auth status --text
```

Jobs that use the Agent SDK or JSON output have another way to get the date: they read `credential_expires_at` in any result message. A developer who wants to renew ahead of that date runs `claude auth login` in the terminal and selects the organization.